Gwen, a QA lead, discovers she is listed as the owner of a security scanning project she only ever glanced at. It was set up by Peter, who left the company last summer, and it really belongs with the new tech lead, Anil.

This happened when the project moved from the earlier version of Claude Security (beta, Claude Enterprise plans), which was retired on November 23, 2026. A move normally keeps the owner and sharing. If the owner had already left the organization, though, the project went to someone it was shared with, or to an organization owner.

Gwen can fix this herself, as can anyone with the "Manage all projects" permission. She clicks "Share", opens the role menu next to Anil's name, and clicks "Transfer ownership".